A night-shift dispatcher named Tobias uses Claude to draft handover notes at three in the morning. The bright white background bothers him in the dim office, and he has been turning his monitor's brightness almost to zero, which makes every other program hard to read.

The Claude app has its own control for switching between light and dark mode, called Theme, so the monitor can go back to normal. The steps are short:

1. Log in to the Claude account and click the initials or name in the lower left corner.
2. Go to Settings > Appearance. In the older Settings layout, go to Settings > General instead.
3. Next to Theme, select Dark.

The same row also offers Light and System, so Tobias can return to it and choose differently when he moves to day shifts.